**Q: We have an MCP-sponsored conference call next week, nothing in person. Do the meeting rules about competitors still count?**

Yes, they do. The conduct rules in the Model Context Protocol (MCP) Antitrust Policy apply to "Project Meetings", a term the policy defines as project-related or sponsored meetings, conference calls, or other forums. A sponsored conference call falls directly inside that definition. The reason for the rules does not depend on the format: when actual or potential competitors meet, there is a risk that someone will improperly disclose or discuss information in violation of antitrust laws, or otherwise act in an anti-competitive manner. Participants must therefore follow the policy's conduct rules on your call just as they would at any other MCP Project Meeting.